Claude Code Action does not let Claude run Bash commands unchecked. A Bash command runs only when one of two conditions is met: an allow rule covers the command, or the safety review passes it. The documentation for the action, which lives in the GitHub repository anthropics/claude-code-action, lists this among the things Claude cannot do on pull requests and issues.